A live test of the Security posture allowlist rule, which alerts when someone off your list of attestation managers changes an attestation, needs one person and one control. The person must be able to attest and must not be on the list. The control must have no attestation and a result that no one relies on, because the test attestation can change that result until it is cleared. The person attests and then clears it. Both activities can take a while to reach the Compliance API Activity Feed.